**The AI impact assessments coming out of ai-governance-legal don't look like the ones our team normally writes. Where does the layout come from, and can I fix it?**

The format is taken from your seed assessment, the prior impact assessment you supply during setup of the AI Governance plugin in Anthropic's claude-for-legal repository. If you didn't provide one, the plugin uses a baseline structure instead. To improve on the baseline, re-run setup and give it a reference assessment this time:

```
/ai-governance-legal:cold-start-interview
```

The assessments themselves are run with `/ai-governance-legal:aia-generation`, which is meant to produce an AI impact assessment (AIA) in your house format.